A technical writer notices an unclear paragraph in the documentation for Anthropic's k12-teacher-skills project and rewrites it. She wrote no code and created nothing from scratch, so she doubts that Anthropic's licensing terms apply to her edit.

The project's Individual Contributor License Agreement (CLA), version 2.2, defines its key term broadly enough to include it. A "Contribution" is any original work of authorship, including any modifications or additions to an existing work, that a person intentionally submits to Anthropic. The submission must be for inclusion in, or documentation of, any of the products owned or managed by Anthropic, which the CLA calls the "Work." Her rewrite is a modification to an existing work and it documents a product, so once she intentionally submits it for that purpose, it fits the definition, provided it is her original authorship.